`summarize_ceo_weekly_updates` and `label_urgent_customer_support`, two TypeScript templates for one-click chat actions in the email-agent demo (`anthropics/claude-agent-sdk-demos`), treat an empty result differently. The first returns early with `success: false` when its search finds no emails, and it never reaches the AI call. The second returns `success: true` with the message "No urgent support emails found" when nothing matches.

```typescript
// CEO summary action
if (emails.length === 0) {
  return {
    success: false,
    message: `No CEO weekly updates found in the last ${weeksBack} weeks`
  };
}
```